A nightly job at a logistics company copies who-can-do-what data from the Claude Admin API into the IT team's spreadsheet. Following a switch to API version `2026-10-21`, three columns come out blank: each group's roles, each member's group, and each role's label.

All three read RBAC (role-based access control) fields that version `2026-10-21` stopped returning:

| Object | No longer returned | Use instead |
|---|---|---|
| RBAC group | `roles` | `role_ids` |
| RBAC group member | `group_id` | `rbac_group_id` |
| RBAC role | `name` | `display_name` |

The `group_id` change also applies to the response returned when a member is removed from a group, so any removal code needs the same edit. In Python, the job now reads:

```python
roles = group["role_ids"]
member_group = member["rbac_group_id"]
label = role["display_name"]
```